**We'd like to force a colleague to log in to Claude again but keep them on the team. I assume signing them out through the API only affects our own organization?**

That assumption is mistaken, because the reach is wider. The Claude API beta endpoint Sign Out User signs a member out of Claude everywhere:

```
POST /v1/organizations/users/{user_id}/sign_out
```

It ends the member's sign-in sessions and removes their trusted devices wherever they use Claude, including other organizations and individual plans. The endpoint does meet your other goal: the person is not removed from your organization and remains a member. Removal is a separate operation, Remove User, which is `DELETE /v1/organizations/users/{user_id}`.